**Q: I'm chasing a crash in my Zoom Meeting SDK app on Windows. I seem to remember that the log file defaults to 5 MB and that logs and dumps get switched on in the init settings. Do I have that right?**

Yes on both counts. The Windows Meeting SDK reference in the partner-built Zoom plugin (Anthropic's knowledge-work-plugins repository) puts these settings in the `InitParam` structure. `enableGenerateDump` enables crash dumps and `enableLogByDefault` enables logging. `uiLogFileSize` sets the log file size in MB, with a default of 5, and `strLogFileFolder` sets a custom path for the log folder.

```cpp
bool enableGenerateDump;            // Enable crash dump
bool enableLogByDefault;            // Enable logging
unsigned int uiLogFileSize;         // Log file size (MB, default: 5)
const wchar_t* strLogFileFolder;    // Custom log folder path
```